**We call Claude through Amazon Bedrock with 18 photos and 4 PDFs in one request. PDFs aren't images, so we're below the 20-image threshold, right?**

Not on Amazon Bedrock. There, and on Claude Models on Google Cloud (Google managed), document blocks such as PDFs count toward the threshold, which puts your request at 22. Above 20, a stricter dimension limit applies to each image in the request.

On every platform, the tally includes all `image` blocks, wherever they sit. Images that you resend from earlier conversation turns count, and so do images nested in `tool_result` content, such as screenshots returned to the computer use tool. Either trim to 20 or fewer image and document blocks, or keep both dimensions of each image at 3,000 px or less.